**Using retrieved documents while keeping a model's general knowledge**

A team adapting Claude to its own material may want the model to make good use of retrieved documents and also to retain what it already knows. Fine-tuning fell short on both counts in the July 2, 2024 Claude Cookbook guide on retrieval augmented generation: it was less effective for external content, and it risked catastrophic forgetting of general knowledge. The approach credited with both benefits was prompt engineering.